**CLI or SDK for creating the agent and environment in Claude Managed Agents? I'd have guessed the SDK is the default.**

The default is the CLI: write the agent and environment as files and sync them with `ant apply`, using `ant` 2.18.0 or later (`ant --version` tells you what you have). If `ant` is missing or older, install or upgrade it.

The SDK is the fallback for when you decline `ant` or it cannot be installed. Treat it as setup that runs once: call `environments.create()`, then `agents.create()`, and save the IDs. Label the code so that nobody runs it per request:

```python
# ONE-TIME SETUP - run once, save the IDs
```

On Claude Platform on AWS or Claude Models on Google Cloud (Anthropic managed), make those calls with that platform's own client.